**Allowed workspace folders**

Allowed workspace folders is a setting on the Config page that Claude for Government administrators use to restrict which local folders users may attach. With it set, the Claude Desktop client refuses folders outside the list in three places: the workspace picker, requests Claude makes during a session, and Claude's file tools. In Cowork, the mode for longer tasks with a local workspace folder, Claude's file tools may read and write in the listed folders.